**My handler for the spend-limit exception in the Python Claude SDK never runs; the rate-limit handler above it grabs everything. Bug?**

It's an ordering problem. In the Python, TypeScript, and C# Claude SDKs, an error class also catches its subclasses, so `RateLimitError` catches `EnforcedSpendLimitReachedError` too. Put the narrower class first. In this sketch, `send_request()` stands for your own call:

```python
try:
    send_request()
except anthropic.EnforcedSpendLimitReachedError:
    ...  # monthly spend cap reached
except anthropic.RateLimitError:
    ...  # any other 429
```

Every error code, which names one specific cause of an error, has its own class. For the spend cap, TypeScript uses `Anthropic.EnforcedSpendLimitReachedError`. C# uses `Anthropic.Models.AnthropicEnforcedSpendLimitReachedException`, which must come before `AnthropicRateLimitException` because that broader class catches it as well.